**I manage IT for a team that uses Claude Desktop over SSH. Where do my policies go, on the laptops or on the servers?**

It depends on what you want to control. An SSH session in Claude Desktop runs Claude Code on a remote machine, and your organization controls these sessions through Claude Code's managed settings. Two locations matter.

Managed settings on the users' computers limit where sessions run, such as which hosts Claude Desktop may connect to. Enforcing hooks is different: for that, the managed settings have to be deployed on the remote machine itself. If you want both host limits and enforced hooks, plan on deploying managed settings in both places. The steps for users' computers apply to people who sign in to Desktop with a Claude account.